Sam, a release engineer, shortened the time limit on the automated commands that his organization's Claude Code policy runs as hooks. He wants to verify the new limit across hundreds of machines without opening each one, and he also hopes to check that the command text was updated.

Telemetry answers the first question only. With `OTEL_LOG_MANAGED_SETTINGS=1`, Claude Code v2.1.274 or later adds `managed_settings.settings`, a redacted JSON view of the resolved managed settings, to the `claude_code.managed_settings_resolved` OpenTelemetry event. Hooks follow the general redaction rules there. Fixed-option and numeric fields such as `type` and `timeout` show their real values, so Sam can read the new `timeout` directly.

Each hook's command, URL, `matcher`, and `if` condition is exported as `"[REDACTED]"`. To check that machines resolved identical settings overall, Sam can compare the `managed_settings.resolved_sha256` digest that the same opt-in adds.